Testing a moving company's quote assistant in PHP, a developer cannot tell whether Claude used the pricing functions or answered without them. A console trace that separates Claude's words from the functions it invoked would settle the question.

The PHP SDK's tool runner (beta) executes tools for Claude and yields each message. Its `toolRunner` call takes four named arguments here: `maxTokens`, `messages`, `model` and `tools`, with model constants such as `Model::CLAUDE_OPUS_5_6` imported from `Anthropic\Messages\Model`. Within `$message->content`, a `BetaTextBlock` holds text and a `BetaToolUseBlock` carries the name of the tool Claude called.

```php
use Anthropic\Beta\Messages\BetaTextBlock;
use Anthropic\Beta\Messages\BetaToolUseBlock;
use Anthropic\Messages\Model;

$runner = $client->beta->messages->toolRunner(
    maxTokens: 1024,
    messages: [['role' => 'user', 'content' => 'Quote a two-bedroom move.']],
    model: Model::CLAUDE_OPUS_5_6,
    tools: [$estimateVolume, $priceMove],
);

foreach ($runner as $message) {
    foreach ($message->content as $block) {
        if ($block instanceof BetaTextBlock) {
            echo $block->text, "\n";
        } elseif ($block instanceof BetaToolUseBlock) {
            echo "[Tool call: {$block->name}]\n";
        }
    }
}
```

`$estimateVolume` and `$priceMove` are `BetaRunnableTool` objects.